**Pages as images: why the density of a PDF matters to Claude**

Claude's PDF support is built on Claude's vision capabilities. Every page of a submitted PDF is processed as an image, and the feature therefore shares the limitations and considerations that apply to other vision tasks.

The formal requirements for a PDF request are few. The file must be a standard PDF, free of passwords and encryption. The request may be at most 128 MB on the first-party Claude API, and other platforms set their own size limits. It may contain at most 600 pages, a figure that drops to 100 when the request's context window is under 1M tokens. Size and page count are both measured over the whole payload, so anything sent next to the PDF counts too.

Meeting those numbers is necessary but not sufficient. Consider two 80-page files: a slide deck with a few words on each page, and a parts catalog packed with small print, complex tables and heavy graphics. Both are within the page limit, yet a dense file like the catalog can fill the context window before that limit is reached.

The Files API addresses a different pressure. A large PDF that has been uploaded there is referenced by its identifier, `file_id`, which keeps the request payload small. It offers no guarantee beyond that, since a request with a large PDF can fail short of the page limit even when the file is referenced this way.

Two remedies are worth trying when a document proves too heavy. The first is to split it into sections. The second, for large files, is to downsample the embedded images, which can help because each page is handled as an image.